**Q: A colleague claims that renaming an attribute in the Anthropic Terraform provider can break a configuration that doesn't even contain the resource. That sounded odd to me, but is it true?**

Your colleague is right. The provider's REVIEW.md points out that Terraform keeps the values a provider returned in the state file, and that the provider is not their only reader. Root outputs read these stored values too, and so do the `terraform_remote_state` consumers behind those outputs. A renamed or retyped attribute therefore breaks configurations that never mention the resource. REVIEW.md lists this under the breaking-change class in which existing state no longer reads, or reads as something else.